Claude in Microsoft Foundry, hosted on Azure, runs in the customer's Azure environment, while Anthropic operates the inference and is the data processor. Anthropic stated both roles when it announced that Claude models were generally available in Foundry. Azure provides the hosting along with the authentication, billing and governance controls that the customer's teams already use.